**I hold the Owner role in Claude Enterprise, so all the rollout decisions are mine, right?**

Usually not all of them. As Owner you are involved in each of the five decisions, but two typically escalate beyond you. Spend, meaning caps and escalation, lands with whoever commits the budget, such as a finance partner or the executive whose line item the rollout is. Visibility, meaning measurement and retention, lands with whoever answers for data risk, such as security, legal or compliance.

The other three decisions in a Claude Enterprise rollout are Structure & Identity, Access and Governance. Those involve other people too, but Spend and Visibility are the two most likely to be decided by someone other than you.